A developer is drawing a network diagram for a factory-maintenance agent that reads machine logs. The server, database, and sandboxes all sit in the plant's data center, so her draft shows the log contents never crossing the network boundary.

The draft needs an outbound arrow. Self-hosted Claude Managed Agents puts the service and the sandboxes on your infrastructure, while the model runs at Anthropic or at a provider that you choose. On every model call, the server sends the conversation so far to that inference provider, and this includes tool inputs and tool results. Unless you configure another provider, the destination is the Claude API.

For the maintenance agent, a command that prints a machine log produces a tool result, and that output travels as part of the conversation on later model calls. Her diagram should show the server sending conversation data to the inference provider.